**In the Cookbook's Outcomes demo, the writer cited sec.gov and still got rejected. The rubric asked for an SEC source, so wasn't the grader wrong?**

The grader was applying the rubric as written. In that Claude Cookbook example of Outcomes, a Claude Managed Agents beta feature where a grader agent checks a writer agent's work, the rubric required a charging operator's GAAP net income or loss from its most recent 10-K or 10-Q, cited to the filing itself and not to a press release. The writer's second draft cited EVgo's FY2024 net loss of $126.7M to an 8-K Exhibit 99.1, which is an earnings press release filed with the SEC. The grader returned `needs_revision`, and the writer then found the actual 10-K. Had the rubric not separated those document types, the loop would have ended one pass early with a worse brief.